Having inherited the crypto books from a predecessor, a staff accountant suspects that some sales were manually tied to particular purchases, and she wants to see which. In TRES Finance those links are spec-ID rules, which name the acquisition lot used for a disposal in place of the default strategy. The tres-cost-basis skill in the TRES Finance plugin for Claude Code views them with the `costBasisSpecIdRule` query. The `outflowSubTransaction_In` filter limits results to chosen disposals. Each rule returns its `outflowSubTransaction`, `disposedLotSubTransaction`, `amountToDispose` and `priority`.

```graphql
query CostBasisSpecIdRules(
  $limit: Int,
  $offset: Int,
  $outflowSubTransaction_In: [String]
) {
  costBasisSpecIdRule(
    limit: $limit,
    offset: $offset,
    outflowSubTransaction_In: $outflowSubTransaction_In
  ) {
    totalCount
    results {
      id
      outflowSubTransaction {
        id
        amount
        timestamp
        asset { symbol }
        belongsTo { name }
      }
      disposedLotSubTransaction {
        id
        amount
        timestamp
      }
      amountToDispose
      priority
    }
  }
}
```